**We use `display: "omitted"` for thinking on the Claude API, so our stream handler drops all thinking-block events. Nothing of value in there, right?**

There is one thing you must keep. In a streamed Claude Messages API response, the last delta of a `thinking` block is a `signature_delta`, and that holds for both `display` values, `"summarized"` and `"omitted"`. Store its `signature` together with the block. So even when every `thinking_delta` has an empty `thinking` string, your handler needs to read the block through to its final delta. This matters when you continue a conversation during tool use, because `thinking` blocks must go back in the `assistant` message as they came.